**Vaulted secrets: fetched tokens and key scope**

A vaulted secret in Claude Managed Agents (beta) is hidden from sandbox code, but two things fall outside that protection. A token that code obtains by using the secret comes back unredacted, so fetch third-party tokens yourself and store them in the vault. The agent can also do anything the key allows. Restrict the key at the service that issued it, granting only the permissions the agent needs.